A Team or Enterprise organization that wants Claude to review its GitHub pull requests on Anthropic infrastructure can use Code Review. An Owner or Claude Ship admin has to enable it first. After that, there are two triggers: activity on a pull request, as each repository's setting allows, and the comment `@claude review`. Organizations using Zero Data Retention or the HIPAA configuration are excluded, and those using customer-managed encryption keys (CMEK) can't use it yet.